For three days, a product manager at an event-ticketing company has been asking teammates whether anyone has heard back from Anthropic about the server they sent in for listing. She keeps a spreadsheet row marked "unknown" and has no idea whether changes were requested.

The answer sits where the submission was made. For the Connectors Directory, Anthropic's directory of connectors such as remote MCP servers and MCP Apps, a submission's status and any reviewer feedback appear in the developer portal at claude.ai/directory/manage. Checking the portal replaces her spreadsheet guesswork.

Every submission gets an automatic policy compliance scan, and only some also get a review from a person, with timing that depends on queue volume. Once the status shows approval, someone selects **Publish** on the connector's page. If the team needs to escalate, the address is `mcp-review@anthropic.com`.